In triage-nda, a skill of Anthropic's legal plugin (knowledge-work-plugins repository), GREEN is the standard-approval class for a non-disclosure agreement (NDA). A GREEN NDA is approved through standard delegation of authority and proceeds to signature, with no counsel review required. The skill also carries a warning that applies to this result as to any other: it assists with legal workflows but does not provide legal advice, and all of its analysis should be reviewed by qualified legal professionals before being relied upon.